**Q: I assumed the industry economics part of Anthropic's competitive-analysis skill always produces a value chain with margins per layer. Is that so?**

That approach applies to only one kind of industry. Step 2 of the competitive-analysis skill in anthropics/financial-services asks Claude to map how value flows, and the method depends on how the industry is structured.

For a vertically structured industry, Claude lays out the value chain layers and the typical margin at each, which is the case you describe. For a platform or network industry, it maps the ecosystem participants and the value flows between them. For a fragmented industry, the focus moves to consolidation dynamics and to how margins differ by scale.